After a theatre's box-office assistant started storing its long seating-and-refunds guide for reuse, the developer noticed that the request doing the storing cost more than an ordinary one. He suspected a bug in his cost logging.

The logging is right. With prompt caching on Claude Opus 5, putting text into the cache (a cache write) is priced above the $5 per million tokens (MTok) base input price. A 5-minute cache write costs $6.25 / MTok, and a 1-hour cache write costs $10 / MTok. The saving arrives later, when cache reads on Claude Opus 5 cost $0.50 / MTok.

For a 100k-token guide, plain input is $0.50, a 5-minute write is $0.625, a 1-hour write is $1.00, and each read is $0.05. His cost model needs separate lines for each write duration and for reads, because a guide written but never read costs more than uncached input.